Half asleep, a database administrator acknowledges a page and never posts anything, while the problem keeps going. The fictional `ONCALL.md` in anthropics/oncall-kit's run1-webshop example lists this among three partial paging states, each of which gets a line in `paging-log.md`.

A pager-ack with no thread activity for **30 min** while the condition persists earns one, and only one, in-thread nudge naming the still-firing signal. It never triggers a re-page. A signal that cleared and then fired again is treated as a **new** paging decision. A page call that "succeeded" but shows no pager incident within **2 min** takes the fallback path, which in the example is an @-mention of `@eng-escalation` in `#checkout-oncall`. The time limits are the fictional team's values.